**Interrupting Claude while it controls apps**

To halt Claude partway through clicking or typing on your Mac, go to the terminal running Claude Code and hit `Esc`. There is a second place to press it, an approved app, but that applies only while Claude holds full control of the screen. Should Claude carry on after that, return to the terminal and use `Ctrl+C`. These keys stop computer use in the Claude Code CLI, a feature that needs macOS 14 or later and an interactive session, and that Team and Enterprise plans offer as a public beta.